The design note for a story-writing app's operations console lists one secret for every call. One planned button opens the text of a message that was flagged, and the developer is deciding which of the team's keys to wire to it.

No key is the right choice. In the Compliance API, a flagged message is read with an access token instead of a key. This holds for both key types that otherwise work with that API: the Compliance Access Key (`sk-ant-api01-...`, created in claude.ai) and the Console Admin API key (`sk-ant-admin01-...`, created in the Claude Console).

The console therefore needs two authentication paths. Calls such as reading the Activity Feed, the record of organization activity, keep using a key, while the flagged-message button authenticates with an access token.